A knowledge manager at a large manufacturer would like Claude to read through the company's entire archive of reports, manuals and memos. Earlier estimates made the project look too expensive to start, given how many files are involved.

When it announced the Message Batches API on October 8, 2024, Anthropic said the API opens up large-scale data processing that was previously less practical or cost-prohibitive. The API processes queries asynchronously at a 50% discount compared with standard API calls. Anthropic's own example matches the manager's idea: analyzing entire corporate document repositories, which might involve millions of files. Anthropic said such work becomes more economically viable through the batching discount. Since the archive review doesn't need real-time answers, the manager can redo the estimate at batch prices.